Hook source display arrived in Claude Code 2.1.75 on March 13, 2026. When a hook required confirmation, the permission prompt began stating where that hook came from: settings, a plugin, or a skill. The release also changed how async hooks reported back. Their completion messages were suppressed by default, though they stayed visible when running with `--verbose` or when viewing transcript mode.